# Briefing: SSH sessions in Claude Desktop reach general availability

**What was announced.** Anthropic published a changelog entry on claude.com titled "SSH sessions in Claude Desktop are now generally available." The entry concerns the Code tab of Claude Desktop. An SSH session in that tab runs Claude Code on a remote machine managed by the user.

**Who can use it.** Five plans include SSH sessions in Claude Desktop: Pro, Max, Ultra, Team, and Enterprise.

**Which machines it connects to.** Linux, macOS, and Windows are all supported as the operating system of the remote machine.

**Where the option is.** Setup begins at the environment selector, which sits under the prompt box in the Code tab. From that selector the user chooses "Add SSH connection" and then picks a folder on the remote machine. The changelog notes that "Add SSH connection" may be found under "Other machines."

**An example.** Consider an engineer on the Team plan who manages and trusts a remote machine that runs Windows. Team is one of the five listed plans and Windows is one of the three listed operating systems, so the engineer can use an SSH session. The engineer opens the environment selector, selects "Add SSH connection," and chooses a folder on the Windows machine. The same steps apply to someone on the Max plan whose remote machine runs Linux.